**I expected to post a plain email address and have Anthropic hash it for the user profile. Is that how the Claude API handles it?**

The hashing is on your side. A user profile, the record for one end customer, has no field for the address itself, so you send `external_user_details.email_hash`. You compute that value, and `name_hash` too, with a function you choose. The hashes let Anthropic see which of your user profiles share a name or an email address. Only values computed the same way match, so use the same function for every profile and handle case and whitespace the same way. If one code path trims a trailing space and another doesn't, their hashes for the same address won't match.